**Q: Is there a ready-made React chat panel for the Zoom Video SDK anywhere in the Claude Zoom plugin?**

Yes. The partner-built Zoom plugin in the anthropics/knowledge-work-plugins repository includes a chat example at `skills/video-sdk/web/examples/chat.md`, and it contains a TypeScript React component named `Chat` for the Zoom Video SDK for Web. The component imports `VideoClient` and `ChatPrivilege` from `@zoom/videosdk`. Its only prop is `client`, typed as `typeof VideoClient`, and it obtains the chat client, the object that sends messages and reads history, by calling `client.getChatClient()`.

```typescript
import { VideoClient, ChatPrivilege } from '@zoom/videosdk';

interface ChatProps {
  client: typeof VideoClient;
}

export const Chat: React.FC<ChatProps> = ({ client }) => {
  const chatClient = client.getChatClient();
  // state, effects and markup follow
};
```